**Design note: how AI Fluency for Scientists moves from planning to delegation**

The Claude Academy course AI Fluency for Scientists (beta) has learners build three things: a workspace where Claude already knows their research so they can stop explaining it, an agent that finds new papers in their field and reports weekly, and a five-task benchmark showing whether a new model is better at their work. Three parts of the course show the path from planning to handing work over.

*Planning comes first.* "Lay the groundwork" asks learners to decide, before an AI sees their work, how they will collaborate with it and which data they are comfortable sharing. The outcome includes a set of rules for what they want to share.

*Context comes next.* "Give AI the context and goals it needs" starts from the observation that an AI without context about your work tends to answer generically. It shows how to make context last from one session to the next. By its end the learner has an AI that knows their research, methods and goals, along with five experiments to try.

*Delegation comes later.* "Learn to work agentically" points out a limit of chat: because the person directs every step, the AI saves time only while that person is present. This part teaches handing over a complete workflow and judging whether its result can be trusted. Learners leave it with a tested skill that performs part of their work as they would, and with an agent that reports on their field each week.